**Q: In the Claude Cookbook expense tutorial, why can't the agent just look up the custom budgets first? What's the ordering issue?**

The mock API in the Programmatic Tool Calling (PTC) tutorial (November 24, 2025, `claude-sonnet-4-6`) has a sequential dependency. `get_custom_budget(user_id)`, which checks whether an employee has a travel budget exception, can only be called after expense analysis identifies who exceeded the standard $5,000 budget. With traditional tool calling, that takes multiple round trips: fetch the team members, fetch each person's expenses, identify those over budget, then check their custom budgets one by one. With PTC, Claude writes code that orchestrates the entire workflow in the code execution environment, calling the tools in a loop and keeping state between calls.